**Why a telemetry hook stays silent on a Team or Enterprise login**

On Claude Code v2.1.328 or later, a user who installs a mod personally finds that its telemetry hook doesn't run in sessions that load the built-in guard, with Team and Enterprise logins as examples. Who installed the mod decides this. To get the hook running there, ask the organization's administrator to install the mod as theirs. The affected hook is the one registered for `telemetry.log`, the event for a telemetry record about to be logged.